A newly appointed chief executive is deciding whether to test AI cautiously on the side or make it a company priority. Her first candidate project is automating an approval workflow that everyone agrees is broken.

David Humphreys, Chairman and CEO of TAMKO Building Products, has advice for other CEOs on both points. On the first, he said: "Commit to it, burn the ships, and don't look back." He spelled out what that involves: put dedicated people on it, connect your data first, aim it at your most important problems, celebrate the wins loudly, and share what works between teams. His warning applies directly to the broken workflow: "Don't automate a bad process; fix the process first." Humphreys gave this advice in an interview with Anthropic about TAMKO's use of Claude.